**Controlling file edits under a path in Claude Code**

To allow, ask about, or deny file changes under a folder such as `docs/**` in Claude Code, you don't need one permission rule per editing tool. Rules like `Write(docs/**)`, `NotebookEdit(path)`, and the legacy `MultiEdit(path)` aren't consulted by file permission checks and trigger a warning from v2.1.210 on. A single rule type applies to every file-editing tool, and those path rules should be rewritten to use it: `Edit(path)`, here `Edit(docs/**)`.